Lena sells surf gear online. Plenty of Californians browse her site and leave without buying, and she wants those same people to see her ad on streaming TV. She has a daily amount in mind but has never set up such a campaign.

The Vibe.co connection for Claude turns a sentence into a draft. Vibe.co is a self-serve streaming TV platform, and its Claude marketplace listing gives an example request that matches her case: "Create a retargeting campaign for my California site visitors at $200/day, optimized for purchases." Retargeting here means advertising to people who have already visited the site.

From a request like this, Claude drafts the budget, schedule, audiences and channels, and attaches Lena's creatives (her ads). The final step stays with her: she reviews the draft and publishes it when she is ready.